**Q: If my deck has no serious errors, will the ib-check-deck report still tell me so, rather than just going straight to the smaller items?**

Yes. The `ib-check-deck` skill, part of the Pitch Agent plugin in Anthropic's anthropics/financial-services repository, tells Claude to lead its report with critical findings, which are number mismatches, factual errors and data contradicting the narrative. When there aren't any, Claude is told to say so explicitly. The skill's reasoning is that "no number inconsistencies found" is a finding, not an absence of one. A clean result on the critical checks is therefore stated outright in the report instead of being left for the reader to infer.